**Upgrading a fixed fleet**

A fixed fleet is a static set of Claude Code self-hosted runner replicas. Upgrading it takes three steps. Read the changelog entries between the version you run and the one you're installing. Then install the newer version or rebuild the image. Finally, restart the runners so that they pick up the new version. On-demand runners follow a different procedure and must not be restarted. Self-hosted environments are in public beta on Team and Enterprise plans.